**The Shape of a Prompt Evaluation Pipeline**

A prompt evaluation, or eval, checks how well a prompt performs across many inputs instead of one. The Claude Academy course "Claude with Amazon Bedrock" teaches a basic version built from four moves. Each test case is taken from a dataset, merged with a prompt template, and sent to Claude, and the reply goes to a grader. A test case is one entry in the dataset, a prompt template is the fixed wording that surrounds it, and a grader is the component that assigns a score to Claude's output.

The course implements this flow in Python with three functions, each holding a single responsibility:

- `run_prompt` executes one prompt for one test case.
- `run_test_case` runs a single test case and grades the result.
- `run_eval` processes the entire dataset.

In the first version, the grading step inside `run_test_case` is only a placeholder:

```python
# TODO - Grading
score = 10
```

Every response receives 10, whatever Claude wrote. The fixed value lets a developer confirm that test cases flow through the prompt, reach Claude and come back as collected results before any grading logic has been written. It says nothing about whether Claude's answers are correct, and building graders that can judge correctness is the next step.

Although three short functions look modest, this structure is the foundation that most AI evaluation systems are built on. Looping over tests is the easy part. The complexity of an evaluation system sits in the grading logic and in prompt optimization.